**Q: Several of us use Legistry, and I can open only some of the companies. If I connect it to Claude, Claude won't see more than I do, correct?**

Correct. Through the Legistry connector, Claude works with your GmbH or UG data in Legistry under your own permissions, and only for the companies you have access to. The German listing puts it as "mit Ihren Rechten und nur für die Gesellschaften, auf die Sie Zugriff haben". A company that a colleague can open but you cannot stays outside what Claude works with on your behalf. Legistry itself, according to its listing in the Claude marketplace, handles formation, bookkeeping and taxes for corporations (Kapitalgesellschaften) in Germany.